A developer-tools engineer pre-approved a plugin's tools in an ordinary server entry, yet the approval seems to have no effect on that plugin's server.

In Claude Desktop on 3P (third-party), Claude Code runs some plugin MCP servers, and those follow different rules. For them, `allow` counts only in two places: a `managedMcpServers` entry with `transport: "policy-only"`, which is meant for plugin-only servers, or `orgPluginSettings`. An `allow` value in another kind of entry does not count.

A second thing to check is Claude Code's own managed settings. They usually win unless `parentSettingsBehavior: merge` is set.

The engineer should move the `allow` rules into a `policy-only` entry or `orgPluginSettings`, then look at the Claude Code managed settings. He should also know that no `toolPolicy` value stops hooks on these servers or to SSH hosts.